**Our spare servers run Windows. Can one of them host a self-hosted Managed Agents sandbox whose sessions use memory stores?**

Not for memory stores. A memory store's contents are kept by Anthropic and copied into your sandbox for the session, with changes synced back. In a self-hosted environment that requires a POSIX host, meaning Linux or macOS. Windows is unsupported because the worker opens memory files with `O_NOFOLLOW`.

The host also needs a writable `/mnt/memory`, since each store's directory is `/mnt/memory/<store-name>/`. These conditions come on top of the general requirement that the SDK worker helpers find `/bin/bash` at that exact path. Put the worker on a Linux or macOS host and check that it can write to `/mnt/memory`.